**`browser_batch` "Permission denied" after a redirect**

A "Permission denied" error from `browser_batch` following a redirect was fixed in Claude Code 2.1.275, released September 17, 2026. The fix changed how the browser extension's per-site check is applied: once the classifier had approved a call, that check was skipped. Bypass mode already behaved this way. The change extended the behavior to Claude in Chrome running in auto mode.